**When to ask an administrator for a copy**

Getting interactive pages, called live artifacts, onto a new device requires an administrator to copy the user's data folders. A copy is also one answer for the other folders that projects, tasks, and scheduled tasks in the Claude tab rely on, although the user can instead copy those by hand and then choose them again. Neither the live artifacts nor those folders travel in an export from Claude Desktop on third-party (3P).